**Monthly dollar ceiling per workspace, and does it work on every platform?**

*Short version: steps to cap what a workspace spends per month? We use the Claude Console and are also evaluating AWS.*

Open the Spend limits page at `platform.claude.com/spending/spend-limits`. In the **Workspace limits** area, pick your workspace from the dropdown, then look for **Monthly spend limit** and click **Set limit** or **Adjust limit** beside it. The cap keeps that workspace under the organization's limits and can't raise them.

For your evaluation, note one exception. On Claude Platform on AWS, the default workspace (the one every organization has) can't be given a spend limit. The same restriction applies on Claude Models on Google Cloud (Anthropic managed).